**The models in the QuickDesign CLI skill, compared**

The QuickDesign CLI skill (the `quickdesign` plugin in Anthropic's claude-plugins-community repository) gives every model it documents a defined job and a condition for use. R2V stands for reference-to-video, I2V for image-to-video, and b-roll here means non-spoken footage.

| Model | Card in `models/` | Role | When Claude picks it |
|---|---|---|---|
| Seedance 2.0 R2V | `seedance-2.0-r2v.md` | UGC, promo and talking-avatar video | By default |
| Nano Banana 2 | `nano-banana-2.md` | Image edits and multi-reference product composition | By default for images |
| Kling 3 Pro | `kling-3-pro.md` | Loops and non-spoken b-roll | As the budget alternative |
| Sora 2 | `sora2-i2v.md` | Cinematic single shots driven by audio quality, 4, 8 or 12 seconds long | On explicit user opt-in only |
| Seedance 2.0 I2V | `seedance-2.0-i2v.md` | Niche use | On explicit user opt-in only |
| Topaz video upscale | `topaz-video-upscale.md` | Raising a final video that is too low-resolution | After the segments are concatenated |

Two of these entries, Sora 2 and Seedance 2.0 I2V, are gated on the user asking for them explicitly. Topaz differs from the rest in timing: it is a post-pipeline step applied to the finished video once its segments have been joined.

The table records roles, and it does not guarantee availability. QuickDesign keeps its model registry in a database, and the registry shifts over time as providers are added, versions are retired and tiers are repriced. For that reason the skill instructs Claude not to hardcode assumptions about models and to query the registry before choosing between alternatives.